# Code review: response handling in a threaded Claude agent

The agent under review calls the Claude API with a message thread (beta), strict tools, streaming, and server-side `fallbacks`. After each response, it runs any tool calls and then always sends:

```json
"thread": {"type": "continue", "previous_message_id": "<previous id>"}
```

**Tool calls run too early.** On models later than Claude 5.5, a response that misses the schema (a rare event) can stop with `schema_enforcement_failed`, or with an `error` event when part of a strict tool call has already streamed. Those tool calls must not run, and the thread must not continue, whether or not the API stored the response. The same holds when a stream drops while a strict tool or a JSON output format is in use.

**The recovery path is missing.** Add a create request that omits the faulty response, so that your own last message comes last. If you rebuild from the SDK thread helper's params, look at the final entry in `messages`. The helper can keep the faulty `assistant` message, and you have to remove it first.

**Fallback turns are treated as continuable.** Each thread is tied to one model, and the API does not store what a fallback model writes. The response arrives, but its `id` is unusable as `previous_message_id`.

**Requested order of checks.** Test `stop_reason` for `"refusal"` and `"schema_enforcement_failed"` first. Then look in `usage.iterations` for a `fallback_message` entry, which this streaming agent reads from the final `message_delta` event. Its presence means a fallback model answered. Only when both checks come up clear should the continue request above be sent.